The CodeWords plugin for Claude, which its marketplace listing presents as a way to build AI agents and automations by chatting, includes four tools for user secrets:

- `list_user_secrets`
- `get_user_secret`
- `set_user_secret`
- `delete_user_secret`

Only the first name uses the plural "secrets"; the get, set, and delete tools all end in the singular `user_secret`.